**Troubleshooting: wrong thread counts and broken message links in a Claude Managed Agents dashboard**

**Problem 1: the dashboard shows more subagents than expected.**
The code probably treats each `session.thread_created` event as a subagent. That event has three triggers: a subagent thread spawned in a multiagent session, the start of an advisor consultation, and a thread created by a workflow run. An advisor consultation has the thread name `anthropic.advisor`. A thread from a workflow run has the run's id in `workflow_run_id`, and that field is `null` on every other thread. Check both before counting.

**Problem 2: links between threads have an empty endpoint.**
The two cross-thread message events use different fields. `agent.thread_message_sent` names the destination in `to_session_thread_id`. `agent.thread_message_received` names the origin in `from_session_thread_id`. Code that reads one field name for both types misses the id on one of them.

**Problem 3: a single-agent session is labeled multiagent.**
The label was likely triggered by `session.thread_status_idle`. Thread status events are seen mostly in multiagent sessions, but a single-agent session's primary thread emits the idle one when it pauses at the session budget. Read the event's `stop_reason` to learn why the thread stopped.

**Problem 4: a thread's badge never changes after idle.**
Four transitions exist: `session.thread_status_running`, `session.thread_status_idle`, `session.thread_status_rescheduled` and `session.thread_status_terminated`. Confirm that the handler covers all four.